**Q: I'm new to Claude Desktop on 3P. If I'm in the middle of a task, can I tell Claude "check on this again later" and walk away?**

You can, in Claude Desktop on third-party (3P) 20.12914.0 or later. In a task in the Claude tab, ask Claude to remind you of something or to check on something later, and it sets a reminder. Claude can also set a reminder for itself, for example to look again at work that's under way.

At the set time, Claude Desktop sends the reminder into the same task, and Claude goes on working there even when you are away. If the app is closed at that time, the reminder is sent the next time the app opens. Any approval prompts in the follow-up work wait for you.